An engineer building a contract-summarizing tool on the Claude Messages API wants a dashboard tile that shows when a person at Anthropic has looked at the company's content. His first plan is to email his account contact every quarter and paste the answer into a spreadsheet.

With Access Transparency enabled for his organization, the tile can draw on recorded events. Each human view of the organization's retained covered content by an Anthropic employee writes an activity of type `anthropic_access` to the Compliance API Activity Feed. Covered content is prompt and response content from eligible Messages API calls or Claude Code sessions. The events are produced per view: Anthropic's internal tooling that can reach covered content is instrumented to emit an event each time a view occurs. The dashboard reads the Activity Feed and picks out the `anthropic_access` activities.